**Q: Our Claude Enterprise org is set up for HIPAA. Can our developers use Claude Code cloud sessions and Remote Control, or are we limited to local use?**

They can, provided your organization has the unified HIPAA configuration, the Claude Enterprise setting for organizations that handle protected health information and have a Business Associate Agreement (BAA) with Anthropic. Once it's applied, an Owner can turn on cloud sessions, cloud scheduled tasks, and Remote Control. Applying the configuration doesn't switch them on for you, and your BAA covers each one only after the configuration is applied and an Owner has that feature turned on. Under the earlier HIPAA configuration for Claude Code (local mode) and Cowork (local mode), none of the three features is available.